Halfway through building a Claude Code plugin for his newsroom, a web developer named Diego gets stuck on one narrow point. He has the Plugin Developer Toolkit (plugin-dev) installed but cannot remember which of its 7 specialized skills deals with his problem, and he has no need to run the full 8-phase workflow behind `/plugin-dev:create-plugin`.

He does not have to pick the skill by name. In the Plugin Developer Toolkit, asking a question loads the relevant skill automatically. Its claude.com marketplace listing gives three examples:

```
how do I create a PreToolUse hook?
how do I set up an MCP server?
what's the best plugin structure?
```

These match the toolkit's coverage of hook development, MCP server integration, and plugin structure and settings. Diego types the question that fits his problem, and the matching skill loads.